If requests to the Claude Compliance API stop authenticating because a date has gone by, the credential involved is a Console Admin API key. A Compliance Access Key can't be the cause, as that type is created without an expiration date. Replace the lapsed Admin API key with a newly created one. The response that identifies this state is a 401 whose message reads `API key has expired.`